**Our modernization work runs as separate projects today. What would the team and its tracking look like at the Systematic level that Anthropic's code modernization playbook describes?**

Systematic is the third of four levels in the example maturity model in Anthropic's code modernization playbook. Organizations at this level have dedicated teams, and those teams follow standardized processes with clear metrics. Their inventories are what the playbook calls "living inventories," which track technical debt scores and how ready each system is for modernization. AI tools also run continuously against the legacy code at the Systematic level, documenting the business rules they find and suggesting refactoring.